Each entry, modification and deletion of trial data is logged with a user ID and timestamp in an audit trail compliant with 21 CFR Part 11. Other electronic safeguards are encryption both in storage and in transmission, password-protected secure servers, unique user IDs with role-based access, and regular automated backups alongside a disaster recovery plan. For physical records, the protection is locked cabinets and access restricted to authorized site personnel. These are the Data Security provisions that Anthropic's clinical-trial-protocol skill, in the anthropics/healthcare repository, lists for protocol Section 10.9.